**Honest question from someone who sits and babysits every Claude Code session: is guiding it by hand the only way to work, or can it carry on by itself?**

Hands-on steering is one option, but Claude Code work can also be done as autonomous goal and loop runs. Choosing between the two approaches is a skill that the Claude Academy course Claude Code in Action teaches as part of steering long sessions. If you go autonomous, keep in mind the course's guidance on checking the output: an unsupervised run should be verified in proportion to how little of it you watched.